# Timeline: Alan Cowen's path from emotion research to Hume AI and Claude

Anthropic's customer case study on Hume AI traces the voice AI company back to the research of its founder, Alan Cowen. Only the founding carries an exact year.

**Doctoral research at Berkeley.** During his PhD in Psychology, Cowen pioneered the use of AI to understand human emotions. He recalled that people studying voice and facial expression "were classifying it in a reductive way." According to the case study, his research found that traditional approaches missed over 80% of the information present in human expressions.

**Work with Google and Facebook.** The research led to collaborations with the affective computing teams at both companies, meaning the teams that work on emotion in computing. Cowen said, "I was an early advocate within those organizations for building empathy into AI models."

**2021: Hume AI is founded.** Cowen had recognized a need for more comprehensive data and research, and he started the company to advance the field of emotionally intelligent AI. Its founding purpose was to build AI systems optimized for human wellbeing.

**Claude is chosen.** Hume evaluated multiple AI models and picked Anthropic's Claude. The decision came down to Claude's vibe and natural conversational abilities. "Claude is very eloquent," Cowen said. "It has a really good personality that people enjoy talking to."

**Integration with EVI.** Hume integrated Claude with EVI, its flagship voice-to-voice AI platform. EVI can detect nuances in a user's tone of voice, produce responses with appropriate emotional resonance, and support a wide range of personalities, accents, and speaking styles. In Cowen's view, Claude's natural language capabilities and emotional intelligence complement the voice processing that EVI performs.